**Q: I've edited a few files in my fork of anthropics/financial-services. Anything I ought to run before I push?**

Yes. Contributors to Anthropic's Claude for Financial Services repository are told to run this check before pushing:

```bash
python3 scripts/check.py
```

The script does three things. It lints every manifest, it verifies that all cross-file references resolve, and it fails if any bundled skill has drifted from its vertical source. Drift matters because each skill is authored under `plugins/vertical-plugins/<vertical>/skills/`, and agents carry synced copies under `plugins/agent-plugins/<slug>/skills/`. The script that propagates skills to those agents is `python3 scripts/sync-agent-skills.py`.